Different peer groups call for different extra columns. A SaaS set can add Rule of 40 and Free Cash Flow (FCF), the latter also suiting capital-intensive businesses. Asset-heavy industries can add CapEx metrics, mature and profitable companies Net Income, and businesses whose depreciation and amortization varies Operating Income. Where seasonality matters, quarterly and last-twelve-months (LTM) figures both appear. FCF Margin measures cash generation efficiency, and FCF Conversion is an advanced option for quality of earnings analysis. All of these are optional additions named in the comps-analysis skill of Anthropic's anthropics/financial-services repository.